**Our agent saves notes to a memory store and signs in to a third-party service with a token from a vault. A teammate told me CMEK treats both the same way. True?**

Your teammate is half right. On Claude Platform, customer-managed encryption keys (CMEK) encrypt Claude Managed Agents (beta) data: agent configurations, environments, webhooks, sessions and their events, memory stores (beta) with their memories and memory versions, and dreams (research preview). The agent's saved notes are therefore under your key.

The token is the exception. Vault credential values in Claude Managed Agents, such as OAuth tokens and client secrets, are encrypted with Anthropic's key. Those values are write-only and are never returned in API responses.